Who holds a setting for a Plugin, what that setting is and when it changed are all recorded in one object in the Claude Enterprise Plugins API. `target` gives the holder, `installation_preference` the setting and `plugin_id` the Plugin. Two date-time fields follow its history: `created_at` marks the target's first setting for the Plugin and `updated_at` the latest change. The `type` is fixed at `plugin_installation_setting`. `GET /v1/organizations/plugins/{plugin_id}/installation_settings` returns these objects in its `data` array, and each one is a `PluginInstallationSetting`.